**I put "Claude Opus 5.5" in as the model, copied straight from an announcement. Isn't that what it's called?**

That is the model's friendly name, which is a label for people and is not its model ID. The Claude API expects the alias, a lowercase, hyphenated string. For Claude Opus 5.5 it is `claude-opus-5-5`.

Take IDs from the exact listed values instead of deriving them from names, because guessed or constructed IDs cause API errors. The Models API reports both the ID and the display name, so the Python SDK can print them side by side. Iterate the page object directly, as it auto-paginates:

```python
for m in client.models.list():
    print(m.display_name, m.id)
```